**Limiting a team to certain connectors or tools in Claude Enterprise**

One group in a Claude Enterprise organization might need to search Jira through Claude without using any other Jira tool, while another group needs no Jira access at all. Custom roles handle both cases, at the level of a whole connector or of single tools on it. An admin goes to Organization settings > Roles, opens the role and selects the Connectors tab beside Permissions. The optional settings found there are the role's connector permissions.